Thirty thousand old support emails sit in an archive at a camping-gear retailer, and an analyst wants each one labeled by complaint type. A loop calls Claude Sonnet 4.6 one email at a time, though no customer is waiting on the labels. The job totals about 40 million input tokens and 2 million output tokens.

At the base rates for `claude-sonnet-4-6`, $3 per million input tokens and $15 per million output tokens, that is $120 plus $30, or $150. Submitting the same requests through the Batch API (the Message Batches API) earns a 50% discount, and the discount covers input as well as output. The effective rates become $1.50 and $7.50 per million tokens, so the archive costs $60 plus $15, or $75. Because this job is mostly input, the input half of the discount supplies most of the saving.